**Choosing a cluster and finding the chart**

A small game studio runs its build tools on EKS. Its administrator, Lars, wants to host Claude Managed Agents sessions there, but he has heard the setup mentioned only alongside GKE, and he is unsure where to get an installable package without cloning a repository.

The Helm chart for self-hosted Claude Managed Agents sandboxes supports GKE, EKS and other Kubernetes clusters with gVisor. It deploys the dispatcher and the sandbox image, with one gVisor pod per session. Its install guide lists known gaps, which Lars should read before relying on his cluster. Each `sandboxes-vX.Y.Z` release publishes the chart under the same version as that release, at this address:

```
oci://us-docker.pkg.dev/anthropic-public-registry/sandboxes/charts/cma-sandboxes
```

Lars picks a release and uses that version of the chart.